**Some of our people use Cowork's features right inside claude.ai chat. Where does their skill use show up in the analytics API?**

That mode is called Chat and Cowork unified, and the Claude Enterprise Get Skill Usage endpoint (`GET /v1/organizations/analytics/skills`) reports skill use recorded while members had it turned on under `chat_cowork_unified_metrics`. The object has two parts: `chat` covers chat conversations and `sessions` covers Cowork sessions.

```json
"chat_cowork_unified_metrics": {
  "chat": { "distinct_conversation_skill_used_count": 0 },
  "sessions": { "distinct_session_skill_used_count": 0 }
}
```

Handle two gaps in your parser. In date-range mode (`starting_date`/`ending_date`), a count is null where it cannot be computed. Where Chat and Cowork unified is not available, the field is left out of the response entirely.